Worried about a runaway job, the developer of a real-estate listing research agent looks for one number that bounds everything. The first idea is to limit how long each reply can be and to treat that as the spending ceiling for the whole job.

Claude Platform has two controls here, and they do different jobs. `max_tokens` caps the length of one response. A session budget caps what one Claude Managed Agents session can spend. A reply limit therefore does not bound the total for a research job that runs many turns.

Set each where it applies. If the agent runs on Claude Managed Agents, give its session a budget, with the amount in cents ("500" is $5). Use `max_tokens` for the length of a single response, leaving room for long turns. Behind both, set a workspace spend limit as the final backstop.